Diego, a site reliability engineer at a ticketing firm, filtered his Terraform lookup by one workspace and got back an endpoint that never names that workspace. A colleague pasted a mistyped ID and got nothing, although one endpoint applies organization-wide.

Both results follow the rules of the `workspace_ids` filter on `anthropic_telemetry_destinations`, the Anthropic Terraform provider's data source for trace endpoints. A destination covers a workspace in three cases: its `workspaces.type` is `all`, its `include` list has the workspace, or its `exclude` list doesn't have it. Diego's match came through `all` or `exclude`, neither of which needs to name his workspace.

The mistyped ID failed because an ID that isn't one of the organization's workspaces matches no destination, not even one whose type is `all`. Destinations in either state, enabled or disabled, can match, so Diego checks `state` separately.